**We delegate Smart Reports by department rather than by group. I've been reading `added_scim_group_ids` in the Claude Compliance API, but shouldn't the departments show up there?**

Departments have their own fields. On the `claude_insights_resource_access_updated` activity from `GET /v1/compliance/activities`, the group arrays hold directory groups, while attribute-based changes to a member's delegated Smart Reports scope use four others:

- `added_scope_attribute`: the directory attribute of the added values ("department" / "cost_center"), unset when no attribute value was added.
- `added_scope_attribute_values`: the values added, as your directory carries them (customer directory text).
- `removed_scope_attribute`: the attribute of the removed values, unset when no attribute value was removed.
- `removed_scope_attribute_values`: the values removed.

All four are optional. A grant on a department would carry `added_scope_attribute` set to "department", with the department's name in `added_scope_attribute_values`.